A chef asks Claude for a three-segment kitchen demo of his hot sauce in a casual, homemade style, and says nothing about angles. Should the shots vary to keep it interesting?

By default they stay the same under the QuickDesign skill, found in the anthropics/claude-plugins-community repository. For documentary or casual UGC videos made of several Seedance segments, all segments share one framing. Cardinal rule #10 in the skill's SKILL.md says not to change camera angle or distance between segments unless the user explicitly asks. The skill reasons that a street interview, kitchen demo or founder POV reads as one camera point, where the cut is the gesture or line, not the angle. The chef's segments would open like this:

```
Seg 1 first frame: "Medium shot framing chest-up, eye-level"
Seg 2 first frame: "Medium shot framing chest-up, eye-level"  (same as Seg 1)
Seg 3 first frame: "Medium shot framing chest-up, eye-level"  (same as Seg 1)
```